**We run experiments that flip request settings for a share of traffic. Users in the middle of a message thread started getting 400s. Related?**

Very likely, if the code is `thread_fingerprint_mismatch`. A message thread (Claude API beta, header `message-threads-2026-08-12`) treats certain request fields as fixed. When a request sends a fixed field with a value that differs from the one stored with the thread, the API rejects it with that 400 error. The error message names the fields involved, so it shows you whether your experiment touched one.

Send identical values for fixed fields on every turn of a thread. To change one, start a new thread with a create request. For experiments, that means choosing the variant when the thread is created and keeping it.